# How a webhook starts a Vercel Sandbox for each managed-agent session

Anthropic's claude-quickstarts repository contains several demos of running managed-agent sessions on infrastructure you control. They rely on a self-hosted environment, which is a work queue rather than a sandbox template. The variant in `managed-agents/self-hosted-sandboxes/vercel/` gives each session one Vercel Sandbox, and a webhook is what starts it.

The entry point is a Vercel Function, `api/webhook.ts`. When Anthropic delivers the `session.status_run_started` webhook, the function checks it with `client.beta.webhooks.unwrap()` and then drains the environment's work queue. Every session it claims goes through the same four steps: the function acks the work item, creates a Vercel Sandbox, uploads `runner/runner.mjs` into it, and launches that file detached.

A delivery serves only as a wake-up signal. Because the function empties whatever is queued each time it wakes, a single delivery picks up the work of any deliveries that were missed. A work item that turns out to be bad is logged and skipped, which keeps it from wedging the items behind it.

Inside the Sandbox, the runner is `EnvironmentWorker.handleItem()` from the Anthropic TypeScript SDK. It offers the agent the default toolset of `bash`, `read`, `write`, `edit`, `glob` and `grep`, and those tools act on the sandbox's real filesystem.

`handleItem()` is one form of a larger SDK helper, `client.beta.environments.work.worker(...)`, which composes the whole worker loop. That loop polls for work, prepares the workdir and downloads the session agent's skills, runs the tools while heartbeating the lease on the work item, force-stops on exit, and goes around again. In the Vercel demo the function does the claiming, and the runner services the one item it was handed.